**Q: Why does Claude Code sometimes ask "Resume this conversation?" and sometimes not? And does it hit my limit the moment I click Resume?**

The dialog can appear on the Pro, Max, and Ultra plans in two situations: you resume a long conversation after a long break, or you resume a long conversation on a different model. It displays an estimate, which is the share of your 5-hour usage limit that the saved conversation alone would use.

As for timing, Claude Code uses that estimated share when you type or send your first message after selecting **Resume**. Note that typing the message counts, so the share can be used before you actually send anything.